**Q: I'm about to block on-device Code sessions in the Claude desktop app for the whole company. Which other settings should ship with that?**

Deploy two more keys alongside `disableDesktopLocalSessions`, the managed setting that turns off on-device Code sessions in Claude Desktop v1.37937.0 or later.

The first is `sshConfigs`, which gives users a working SSH connection. It matters because once local sessions are off, new sessions in the Code tab default to the first SSH connection if one is configured. The second is `sshHostAllowlist`, which limits the hosts that users can reach. `disableDesktopLocalSessions` leaves SSH sessions to other hosts unaffected, so use the allowlist to narrow those destinations.